# Test plan for a plugin event consumer

The consumer under test reads the Compliance API Activity Feed of a Claude Enterprise organization and links events to records fetched from the Plugins API. Each case states a trigger and the behavior the consumer must handle.

1. **Upload with an Enterprise Admin API key.** The event's `api_actor` and the new version's `created_by` show the same `apikey_` ID. Assert that they match.
2. **Version stored by a Git synchronization.** The event carries a `system_actor`. Assert that no key lookup is attempted.
3. **First upload that creates the library marketplace.** Expect `marketplace_created`.
4. **`marketplace_updated` arrives.** Two causes are possible: the default installation setting changed, or an administrator or owner started a synchronization in claude.ai. Assert that neither is assumed.
5. **Marketplace deleted in claude.ai.** Expect one `marketplace_deleted` for the marketplace and its plugins together.
6. **Share given, then withdrawn, in claude.ai.** Expect `role_assignment_granted`, then `role_assignment_revoked`. A filter on the `claude_plugin_` prefix drops both.
7. **List and lookup calls.** Expect no events, because these reads are not recorded.
8. **Archive download of a member-owned plugin.** `claude_plugin_archive_accessed` is the only event for a read, and it is not guaranteed, so the test must pass without it.
9. **Ordinary join.** Plugin, version, and marketplace IDs in events resolve directly against API results.
10. **Installation event.** `plugin_installation_preference_updated` must be resolved by `name` together with `marketplace_id`.
11. **Scan event.** `plugin_version` in `claude_plugin_security_scan_completed` must never be used as a version ID, and no plugin version field matches it.
12. **Unlisted marketplace.** An event naming a marketplace the API does not list, such as one of plugins Anthropic publishes, is kept without error.